**Sections of AI Fluency for Scientists**

AI Fluency for Scientists (beta) on Claude Academy is organized into six sections, in this order:

1. Lay the groundwork
2. Give AI the context and goals it needs
3. Build good habits for working with AI
4. Learn to work agentically
5. Find the edge of Claude's evolving capabilities
6. Set benchmarks for the progress that matters to you